An agency account manager is about to show campaign results on a conference room screen. The default light grey background and blue-and-orange charts do not suit the occasion, and her client's logo is green and gold. She asks whether the look can change.

With the `/build-dashboard` command in the data plugin of Anthropic's knowledge-work-plugins repository, styling is something the user can request. The skill's tips name two options for different styling, "dark mode" and "presentation mode", and add that users can ask for a specific color scheme to match their brand.

The command takes a free-text description in this form:

```
/build-dashboard <description of dashboard> [data source]
```

She can therefore describe the campaign dashboard she wants and ask for "presentation mode", or for a green and gold color scheme that matches the client's brand. The result is a single self-contained HTML file.